**`_template/README.md` in claude-code-playground**

`_template/README.md` is the README template kept in the anthropics/claude-code-playground GitHub repository, a playground of Claude Code setups, skills and demos maintained by the Anthropic DevRel team. An author adding an entry, meaning one shared setup, skill or demo with its own folder, copies the template into that folder as README.md. The author then fills in every section, deletes the comments, and works through PREFLIGHT.md before opening a pull request. Outside contributions to the repository are not accepted yet.